**Q: Will root-cause-capa send the 8D to the customer or file it in our quality system?**

Neither. This Claude for Manufacturing skill drafts the customer-facing pack and hands it to a person; it never sends the pack. Nothing meant for a customer leaves until someone has reviewed the redaction diff, the reviewable record of what was removed from the internal 8D (the eight-discipline corrective action report). The skill describes that review as the closing gate of the plugin's Chain 2.

The investigation also writes nothing back to any system of record. The 8D that it drafts is a document for the quality owner to file.